Three effort levels, `low`, `medium`, and `high`, each match a family of everyday workloads on Claude Fable 5.2. Effort determines how much thinking, tool calling, time, and token spending goes into a turn.

- `low`: quick back-and-forth, well-specified tasks, and high-volume work.
- `medium`: chat, interactive coding, and everyday knowledge work.
- `high`: research, hard coding, agentic work, and long unattended runs.

These pairings are a guide for choosing, and the choice should be checked against your own evals.